**Q: I saw "Secure AI Agents" in the Claude marketplace plugins. Who makes it, and what does it do?**

It comes from Palo Alto Networks, and its full name is Idira Secure AI Agents. The plugin's stated purpose is to secure AI agent access with identity-first controls. According to its marketplace listing, it connects Claude to any MCP server and to any database through one governed path, which Palo Alto Networks calls the Idira Identity Broker. The broker is the intermediary in that arrangement: when Claude needs one of those servers or databases, it reaches it by way of the Idira Identity Broker. The shorter title, "Secure AI Agents," is how the plugin is labeled in the marketplace.